"Best Practices for Government: Expanding Claude Across Your Department", an Anthropic webinar scheduled for January 20, 2027, was described by Anthropic as a practical walkthrough. The subject of the walkthrough was a clear path that begins with a first test and ends with a managed rollout. Two products were in scope, Claude Code and Claude Desktop, and three cloud platforms were named for the rollout: Amazon Bedrock, Google Cloud's Agent Platform, or Microsoft Foundry.